Sensitivity label blocking, in beta for Claude Enterprise plans, doesn't apply list changes instantly. An update to the blocklist of Microsoft Purview labels usually reaches the Microsoft 365 connector within 30 minutes. People using Claude for Excel, PowerPoint, Word, or Outlook may need to reload or reopen the add-in. After a change takes effect, Claude can't open newly blocked content, but whatever it already read stays in existing chats.